Aisha ships her MCP (Model Context Protocol) server as an npm package and is unsure what her release pipeline should do first: list the server or release the package.

The example GitHub Actions workflow for the MCP Registry (currently in preview) publishes the underlying npm package first:

```yaml
- name: Checkout code
  uses: actions/checkout@v5

- name: Set up Node.js
  uses: actions/setup-node@v5
  with:
    node-version: "lts/*"

- name: Install dependencies
  run: npm ci

- name: Run tests
  run: npm run test --if-present

- name: Build package
  run: npm run build --if-present

- name: Publish package to npm
  run: npm publish
  env:
    NODE_AUTH_TOKEN: ${{ secrets.NPM_TOKEN }}
```

The npm credential is the `NPM_TOKEN` secret, passed as `NODE_AUTH_TOKEN`. Only after `npm publish` does the workflow install and verify the `mcp-publisher` tool, authenticate to the MCP Registry, and publish the server there. Aisha keeps that order in her own file.